Level 1 is the metadata tier of an Agent Skill's content: the `name` and `description` found in the Skill's YAML frontmatter. Claude always loads this metadata at startup and includes it in the system prompt. Nothing else from the Skill occupies context until the Skill is triggered, which is why you can install many Skills without a context penalty.